**Three ways to lay out an Agent Skill for progressive disclosure**

An Agent Skill is a directory whose main instruction file is `SKILL.md`. Progressive disclosure means that this file acts as an overview and points Claude to detailed files that are loaded only when a task calls for them. Three layouts are common, and the shape of your content suggests which one to pick.

*Choose a high-level guide with references when the Skill has one common task and several advanced features.* `SKILL.md` holds the YAML frontmatter and a short quick start, followed by links such as `**Form filling**: See [FORMS.md](FORMS.md) for complete guide`. Files like `FORMS.md`, `REFERENCE.md` and `EXAMPLES.md` stay unloaded until Claude needs them.

*Choose domain-specific organization when the Skill spans multiple subject areas.* Each domain gets its own file, so Claude avoids pulling in irrelevant context. A question about sales metrics requires only the sales schemas, and finance and marketing data go unread. Token usage stays low and the context stays focused.

*Choose conditional details when basic instructions usually suffice and only some requests go deeper.* A DOCX Skill can state inline that simple edits are made by modifying the XML directly, then link `REDLINING.md` for tracked changes and `OOXML.md` for OOXML details. Claude opens those two files only when the user needs those features.

All three layouts share one structural rule: keep references one level deep. Every reference file should be linked directly from `SKILL.md`, so that Claude reads the complete file when it becomes relevant.